**Q: My plan is to save the Vercel connector in Claude Tag now and switch it on for our engineering channel later. It stays off until I enable it somewhere, doesn't it?**

It doesn't. In Claude Tag, the first credential you add for a service such as Vercel from the **Claude's connectors** tab is on in every workspace and channel as soon as you save it. Clicking **Connect** is the save step, and Claude can check Vercel deployment status and logs in any channel where the connector is on. If you want narrower reach, such as your engineering channel alone, review where a new connector applies before you save the connector rather than afterward.